**Checking an adaptive thinking migration before cutover**

To learn how a switch away from `budget_tokens` affects an application, a developer should try it on a sample first and shift traffic afterward. The sample consists of real Claude API requests, sent with adaptive thinking. Results are compared with those from extended thinking on how good the answers are, how long they take, and how many tokens go to thinking. That last figure is read from `usage.output_tokens_details.thinking_tokens`.